# What the session cost means in a Claude Desktop on 3P status line

Claude Desktop on third-party (3P), version 4.4212.0 or later, can show a status line above the message box. An administrator names a program in the `sessionStatusLine` key, the app passes that program one line of JSON on standard input, and the first non-empty line it prints is displayed. One input field is `cost.total_cost_usd`, the session's estimated cost so far.

The value is a number in US dollars, such as `1.24`, written with up to six decimal places and never with an exponent. It is present only while `inferenceModelPricingEnabled` is on and the session has an estimate. The figure exists for display, and the provider's bill can show a different amount.

Claude Desktop adds up the sum itself, on the user's device. Sessions in the Claude tab and the Code tab are covered, and so are Code sessions over SSH. On a device with no status line set, the same total appears in the built-in "Session cost (estimate)" line above the message box.

Two things can make the number lower than expected. The first is pricing: a model ID that Claude Desktop can't match to a Claude model, such as an opaque gateway alias, contributes nothing, and no part of the input marks the sum as partial. Giving that ID a rate in `inferenceModelPricing` makes only its later usage count.

The second is timing. A turn joins the sum when its result arrives, because the result is what closes the turn. The result can come seconds after Claude's answer ends, for example when a Stop hook runs first. The program can then run twice for one turn, and the `cost` in the first run may not include that turn yet.